**A teammate shared a Claude Code skill, and on my Windows machine it says it "requires bash" but Git Bash wasn't found. What do I do?**

The skill's frontmatter sets `shell: bash`, and your machine doesn't have bash. Claude Code reports this before the skill's injected shell command runs at all:

```text
Skill <name> requires bash (`shell: bash` in frontmatter) but Git Bash was not found
```

Either of two fixes applies. Install Git for Windows, or edit the skill's frontmatter to use PowerShell instead:

```yaml
shell: powershell
```

The first option leaves the shared skill file untouched, while the second is a change to the skill itself.